**Atlassian Forge Skills: what the plugin is made of**

Atlassian Forge Skills is a plugin in the Claude marketplace, listed at claude.com/marketplace/plugins/atlassian-forge-skills. Its one-line description reads: "Forge app builder skill bundle with Forge MCP configuration for Atlassian Forge workflows." That sentence names two parts, a set of skills focused on Atlassian Forge and a configuration for MCP (Model Context Protocol), both packaged for people who build Forge apps.

One area of work that the plugin takes on is getting an app started and getting it shipped. The listing calls this scaffolding and deploying apps, where scaffolding means setting up an app's initial structure. Three items are named under that heading. The first is the command

```
forge create
```

and the other two are templates and dev spaces.

A second area is reference lookup, and this is the capability that the listing ties directly to MCP. According to the listing, two bodies of material can be looked up via MCP: the Forge docs and the Atlassian Design System.

Taken together, these areas show why the plugin is described as a bundle. It pairs tasks that a developer carries out on an app, such as scaffolding it and deploying it, with a way of consulting Forge documentation and Atlassian's design system, and it delivers both under the single name Atlassian Forge Skills.